A multiplier of 0.025 on the base input price sets what a prompt cache hit or refresh costs on four models: Claude Fable 5.2, Claude Mythos 5.2, Claude Fable 5.1, and Claude Mythos 5.1. Hits and refreshes are billed together as cache reads. On the two 5.2 models the multiplier applies to an $8 USD base rate, which gives $0.20 per million tokens. No single cache read figure holds for every Claude model.